**Worked Example: A 12-Second Sneaker Video with Seedance 2.0 R2V**

A user wants a UGC (user-generated-content style) ad in which a woman holds their sneaker in a selfie video. Claude, following the QuickDesign skill from the anthropics/claude-plugins-community repository, already has an edited still from nano-banana-2 that composites the woman and the shoe. It also has the user's raw side and top photos of the product.

For this kind of ad, the skill has Claude send both kinds of image to Seedance 2.0 R2V (reference-to-video). The edited still goes first, as `@Image1`, and anchors the action, pose and setting. The raw photos follow as `@Image2` and `@Image3`, serving as pixel anchors so that the shoe does not drift or hallucinate across 12 seconds of motion.

```bash
quickdesign video generate \
  --provider seedance \
  --reference-image /path/to/banana-edit.png \
  --reference-image /path/to/product-side.jpg \
  --reference-image /path/to/product-top.jpg \
  --duration 12 \
  --aspect-ratio 9:16 --resolution 1080p \
  --prompt "@Image1 — UGC selfie. The held shoe matches @Image2 / @Image3 exactly. The woman speaks: \"...\"" \
  -o ./seg.mp4 --wait
```

Two product photos against one action frame might seem likely to take over the clip. The skill says they do not dominate the action: Seedance 2.0 treats them as identity locks for the prop. It compares this to `audio_urls`, which serves voice continuity, with the same pattern applied here to visual identity.

The prompt says almost nothing about how the shoe looks, and that is intentional. Describing a product in prose while also passing it as `@Image2` is on the skill's list of common mistakes, because verbose prose dilutes the reference signal. The photos carry the product, and the words are kept for action and setting.